**Q: How concrete should "next steps" be in a `/claude-api hillclimb` report, especially when the score barely budged?**

Concrete enough to act on, and offered without waiting to be asked. Name the levers still available for the Claude-powered app, for example:

- `effort=medium` looked promising on latency, but the prompt wasn't re-tuned for it.
- The `summarize` tool description is still vague.
- The eval's judge could move to `claude-sonnet-5-6`.

Also list anything that seemed to need a bigger change than the target allowed. If the test score didn't move beyond noise, say that honestly and describe what you would try with more budget. That helps the app's owner more than a marginal gain dressed up as a win.